**`path_prefix` in List Memories**

`path_prefix` is an optional string query parameter of List Memories, the beta Claude API endpoint `GET /v1/memory_stores/{memory_store_id}/memories`. It limits the results to memories (text documents at paths in a memory store) whose path begins with the given value, for example `/notes/`. Leaving it out lists the entire store. Because the value shows up in request URLs, it must not contain secrets or personally identifiable information.

```
GET /v1/memory_stores/{memory_store_id}/memories?path_prefix=/notes/
```